# Worked example: an internal gateway leaves the Claude Desktop on 3P agent without a proxy

A company runs its inference gateway on the internal network under `example.corp`. Its PAC (proxy auto-configuration) script returns `DIRECT` for the gateway and names `proxy.example.com:8080` for public hosts.

The agent, the Claude Code engine that Claude Desktop on 3P runs for sessions, takes one proxy: the one resolved for the inference endpoint. Inference, its remote MCP connections, and in Code sessions its web fetches and plugin installs all share that answer, because per-host PAC rules are not re-evaluated inside the agent. (For a local Code session the app also asks the script about GitHub's hosts and adds direct ones to `NO_PROXY`, by the rule for the `egressProxyPacUrl` setting.) Here the answer is `DIRECT`, so the agent has no proxy at all, even for public hosts the script would proxy.

To send the agent's other traffic through the proxy, the administrator sets `HTTPS_PROXY` and a `NO_PROXY` entry for the gateway's domain in Claude Code managed settings, which take precedence in Claude Desktop 1.44121.1 or later:

```json
{
  "env": {
    "HTTPS_PROXY": "http://proxy.example.com:8080",
    "NO_PROXY": "localhost,127.0.0.1,::1,.example.corp"
  },
  "parentSettingsBehavior": "merge"
}
```

This `managed-settings.json` is the devices' first, so it includes `parentSettingsBehavior`; without that key it could replace Claude Desktop's policy, sandbox included. In existing settings the key stays as it is.

These variables reach the agent process only. The app, the sandboxed shell and other traffic that bypasses the app proxy are unaffected. One exception exists in Claude Desktop 20.24353.0 or later: while a proxy is pinned from managed configuration, they also govern Git fetches and pushes the app makes for local Code sessions, and a host Git can't reach through the proxy belongs in `NO_PROXY`.